An employee at Acme approves a developer's app so that Acme can pay for Claude API usage in the developer's product, and later that employee leaves Acme. The link survives the departure, because it was never the employee's: it belongs to Acme's Claude organization. In Linked billing (beta), this tie between Acme's organization and the user profile that represents Acme in the developer's organization is called a connection.